Someone who wants a finished slide deck from a written description, without leaving the chat, can use a plugin made for that job. The user explains what the presentation should be, and a designed deck on their Brand Kit lands in their workspace, according to the plugin's listing in the Claude marketplace on claude.com. The plugin that builds and edits presentations this way is Beautiful.ai.